Halfway through a long prompt about a React component, Wei spots a typo near the beginning. His habit is to hold the left arrow key until he gets there. He also taps the down arrow many times to reach the right file when he mentions one.

With Claude Code's fullscreen rendering (a research preview, enabled with `/tui fullscreen`), the mouse handles both jobs. A click inside the prompt input places the cursor at that spot in the text he is typing, so he can click next to the typo and fix it.

The suggestion lists respond to the mouse too. When he types `/` for commands or `@` for files, hovering highlights the row under the pointer, and clicking a suggestion accepts it.